**Full report and lite report compared: what a reviewer sees**

When a Claude app under `/claude-api hillclimb` evaluation consumes or produces artifacts (input images or PDFs, computer-use screenshots, generated HTML, SVG or plots, files that the model wrote), a person reviewing a case should be able to look at the artifact itself. A bare filename is not enough. The eval runner records each artifact as an attachment with a `kind` and a `ref` path, and the two report types treat that record differently.

| Attachment `kind` | Full viewer (Transcripts tab) | Lite report |
|---|---|---|
| `image`, `svg` | Drawn inline | Not rendered |
| `html` | Sandboxed, scrollable iframe | Not rendered |
| `pdf` | The browser's native viewer | Not rendered |
| `json`, `text` | A `<pre>` block | Not rendered |
| Anything else (`file`: docx, pptx and so on) | Download chip | Not rendered |

Every rendered kind in the full viewer has a Hide/Show toggle. File size matters there as well: files below about 2 MB are embedded in `report.html`, and bigger ones remain download links so that the report stays a manageable size.

The lite report does one thing for transcripts, which is to link each trace file. The user, and the analyzer that reads transcripts between rounds, follow the `ref` and open the artifact directly from disk.

Both report types therefore depend on the same convention. Write every `ref` relative to the flow root, as in `v2/out/case_3.html`, whichever report is in use. The full viewer fills its prebuilt slots from that path, and a reader of the lite report uses it to locate the file.